**If I revoke one of Claude's Microsoft 365 permissions in Entra, it's gone for every user, correct? And what are the clicks?**

The revoke applies to your tenant, but individual grants survive it. As a Microsoft Entra administrator, open **Enterprise applications** in the Microsoft Entra admin center, select **M365 MCP Server for Claude** (remove the application type filter if it's missing), and open **Permissions**. On the **Admin consent** tab, locate the permission under **Microsoft Graph**, open the menu beside it, choose **Revoke permission**, and confirm. Then look at the **User consent** tab. Anyone listed there keeps their own grant for Claude's Microsoft 365 connector, and you remove those grants with Microsoft Graph or PowerShell.